**Which key checks the signature on a Managed Agents webhook?**

A developer wiring up webhooks for Claude Managed Agents in Go may already know `ANTHROPIC_API_KEY`, one of the credentials that `anthropic.NewClient()` resolves from the environment. Signature verification relies on a differently named key. When a handler calls `client.Beta.Webhooks.Unwrap(rawBody, r.Header)` in the Anthropic Go SDK's beta namespace, the method verifies the signature before handing back a parsed event, and the key it verifies with is `ANTHROPIC_WEBHOOK_SIGNING_KEY`.